**Typed functions for a tool-calling sandbox**

Code that a model writes for a sandbox needs functions to call. A Model Context Protocol (MCP) host builds them from the tool definitions of each server, using the arguments of a tool and, if the server supplies one, its `outputSchema`. That optional schema is what makes a precise return type possible. A generated TypeScript function `logging_getLogs(input)` has this body, where `LogEntry` is an interface with `timestamp`, `message` and `level` strings:

```typescript
return mcp.callTool<{ entries: LogEntry[] }>("logging_getLogs", input);
```

This API generation is step 1 of programmatic tool calling, or "code mode".